**My lead says an old model ID keeps working forever as long as we never touch it. True?**

Your lead is mistaken. Anthropic retires older Claude models on a regular basis, as safer and more capable models launch. A model ID written into your code names a model that can later be retired, so an application built on an older Claude model should expect to move to a newer one at some point. Anthropic publishes every API deprecation, with recommended replacements, at https://platform.claude.com/docs/en/about-claude/model-deprecations. Compare the Claude models your code calls against that list to see whether any of them are affected.